**The five document tiers of the knowledge-wiki quickstart, compared**

Anthropic's knowledge-wiki quickstart (`managed-agents/knowledge-wiki` in anthropics/claude-quickstarts) distills SEC filings about a take-private deal into a markdown wiki on Claude Managed Agents. A tier is a named set of filings that `fetch_data_room.py` downloads and converts to text.

| Tier | Filings | Notes | Recorded run |
| --- | --- | --- | --- |
| `core` (default) | 8 | 2.8 MB of text; includes an FY2022 annual report | 23 minutes, about $16 at list price |
| `quickstart` | 8 | short filings around the deal | none |
| `mini` | 26 | less text than `core` | none |
| `standard` | 37 | | none |
| `full` | 42 | everything from the deal window; leaves out the FY2022 annual report in `core` | none |

Filing count is a poor guide to size here. The `mini` tier has 26 filings against the 8 in `core`, yet it holds less text. Nor is `full` a superset of `core`, because it omits the FY2022 annual report.

Only `core` has a measured cost, and even that $16 is not a fixed price, since model, corpus and current pricing all change the result. On the other four tiers, and on a folder of one's own documents, the notebook shows a list-price estimate ahead of the build and halts when the estimate exceeds the user's budget.

Tiers are not meant to be mixed. The build reads whatever sits in `data_room/docs`, so that folder has to be emptied before a different tier is fetched. The fetch script stops if it finds another tier's files there.